**`UserPromptSubmit`**

`UserPromptSubmit` is a hook event in both the Python and TypeScript versions of the Claude Agent SDK. The SDK calls a callback registered for it when a prompt is submitted. That trigger also covers a turn that Claude Code starts on its own, so the callback can run even when no person submitted anything. A common use is to inject additional context into prompts.